**Since it's still Anthropic running the API, signing up for Claude Models on Google Cloud (Anthropic managed) just adds Google billing to the account we have, correct? Same workspaces, same Zero Data Retention?**

That isn't how setup works. It creates a new Anthropic organization, separate from any that your company already has, and three things from the old one don't carry over:

- workspaces
- Claude Console settings
- a Zero Data Retention arrangement

If your existing organization has Zero Data Retention, it does not extend to the new organization, so confirm the new one's status separately before moving traffic. A workspace ID from your old organization also isn't the one to configure. Get the ID (it starts with `wrkspc_`) from the new organization's Claude Console, under Settings > Workspaces.